**Local network access in Claude Desktop's built-in browser**

Claude Desktop, the desktop surface of Claude, includes a built-in browser. A Claude changelog entry announced that this browser now lets a user allow a site to reach their local network. The permission is set per site, meaning that each site carries its own choice.

Two kinds of target fall under this permission. The first is an app on the user's own computer. The second is a device on the user's network. When an HTTPS site tries to reach either one for the first time, the built-in browser asks, and the user decides whether to allow the connection.

The answer is then kept. Claude Desktop stores it in a setting named "Local network access," which is found in the browser's menu and is held separately for each site.

The feature can be read as three connected parts:

1. **The trigger** is an HTTPS site's first attempt to reach an app on the computer or a device on the network.
2. **The decision** belongs to the user, who is asked whether to allow that site.
3. **The record** is the per-site Local network access setting in the built-in browser's menu, where the choice stays.

Because the setting is per site, a choice recorded for one site describes that site's access, and a different HTTPS site prompts its own question the first time it tries.